**"ZDR eligible" for `count_tokens`: is that unconditional?**

*Someone in a forum thread said Claude's token counting is zero-retention for every model, full stop. True?*

The claim is half right. Token counting on Claude Platform, served by `/v1/messages/count_tokens`, is eligible for zero data retention (ZDR). This is the endpoint that estimates how many input tokens a message contains before you send the request. The eligibility carries an exception that the forum post dropped: restrictions apply to Covered Models. "Every model, full stop" therefore overstates it. Before treating a counting call as unrestricted under ZDR, check whether the `model` you pass is one of the Covered Models and what restrictions apply to it.